**Code review: one Python client for both Google Cloud offerings**

The change adds Resumable Messages (beta, header `resumption-2026-10-08`) to a client built on the Python SDK with prompt caching. A turn pauses, returns a resumption token, and continues in a later request. This helper supplies two request fields:

```python
def turn_settings(resume_count):
    return {
        "max_tokens": 4096 * (resume_count + 1),
        "server_timeout_minutes": 45,
    }
```

**Comment on `server_timeout_minutes`.** The value 45 is within the field's range of 15 to 60, yet it is too high for Claude Models on Google Cloud (Anthropic managed). Requests there can end after 30 minutes and then have no token. The 60-minute default has the same problem. Use a number from 15 to 29 so the pause comes first.

**Comment on `max_tokens`.** The limit grows with each resume. On Claude Models on Google Cloud (Google managed), a Python SDK client that uses prompt caching should send one unchanged `max_tokens` across the turn. The same holds for Go (`MaxTokens`), Java (`.maxTokens()`) and PHP (`maxTokens`).

**Author's question: can we reorder the body instead?** Ordering is the general rule for prompt caching on the Google-managed platform: in every body, `messages` goes before `resumption` and before any other top-level field that changes during the turn. With those four SDKs, the fixed limit is used in its place.

Revised helpers:

```python
def anthropic_managed_settings():
    return {"max_tokens": 4096, "server_timeout_minutes": 29}

def google_managed_settings():
    return {"max_tokens": 4096}
```